"Our Azure admin says the Foundry side is set up, so can I start sending requests?" asks a developer building a crossword-clue generator for a puzzle magazine. The admin has created a resource and nothing more.

That is only the first of two steps. Microsoft Foundry organizes Claude access in two levels. The outer level, the resource, contains the security and billing configuration. The inner level, the deployment, is the model instance that the API calls. A Claude model is available for API calls only once it has been deployed within a resource.

The developer's next move is to open the Foundry portal and deploy a Claude model into the admin's resource. If the magazine later adds a tool for sudoku commentary, it can use the same resource, because a resource holds one or more Claude deployments.